A.Team is one of the service partners on the Claude Marketplace, where it carries the Select tier label. The company says it builds intelligence systems with three traits: they embed into a customer's existing workflows, they learn from that customer's decisions, and they get smarter with every business cycle.